**Is PayPal's AMOS just a faster way to produce the same reports account managers already had?**

Speed is one part of it, but PayPal's Claude case study on claude.com reported more than that. AMOS, the Account Management Operating System that PayPal's account management teams use and that is built on Claude, cut report prep time to 5–10 minutes. It also surfaces weekly merchant growth signals, and the case study says some of those signals were previously undetected. The reported outcome is that account managers are freed up to spend more time with merchants.